Tom has spent twenty minutes clicking through the Claude for Government tenant admin portal, looking for a way to switch a deactivated organization back on before a planning team returns to work. He is a tenant administrator and assumes he has overlooked a button somewhere.

Reactivating an organization is one of the steps that only Anthropic can do, and adding credits is another. The Readiness page, at **Settings > Readiness**, lists what is blocking the tenant's organizations from using Claude, and a blocked step there can name who it is waiting on, for example **Waiting on Anthropic**.

When a Readiness step belongs to Anthropic, the tenant administrator moves it forward by contacting their Anthropic representative. Tom stops searching the menus and writes to his representative, naming the organization that needs to be reactivated.